A contributor's fix for a release-blocking defect in the Model Context Protocol (MCP) specification has just won its emergency vote, two weeks before release. He asks why the PR has not been merged.

SEP-3398, an MCP process proposal accepted 2026-10-14, requires more than the vote during hard freeze, the final month before release. Approval and validation must both be complete before merging. The correction needs review from the affected implementation maintainers, and the relevant regression and conformance checks must be run. If the fix changes observable protocol behavior, the applicable conformance coverage has to be updated too. The process also calls for recording the vote, the decision, the validation results, and any implementation guidance that changed. Affected SDK maintainers are notified, and both the SDK readiness summary and the release notes are updated.